**I have two IDs and can't tell which is the user and which is the Workspace**

I'm filling in the path for the Claude API's Get Workspace Member endpoint and have two long strings. What does each kind of ID look like?

**Answer:** The prefixes in the example response are a useful guide. For Get Workspace Member, a beta organization endpoint of the Claude API, the sample user ID begins with `user_` and the sample Workspace ID begins with `wrkspc_`:

```json
{
  "type": "workspace_member",
  "user_id": "user_01WxYzAbCdEfGhJkMnPqRsTu",
  "workspace_id": "wrkspc_01AbCdEfGhJkLmNpQrStUvWx",
  "workspace_role": "workspace_admin"
}
```

In `GET /v1/organizations/workspaces/{workspace_id}/members/{user_id}`, the Workspace ID follows `workspaces/` and the user ID follows `members/`. With those sample values, `wrkspc_01AbCdEfGhJkLmNpQrStUvWx` comes first and `user_01WxYzAbCdEfGhJkMnPqRsTu` ends the path.